**Credentials by tool for the operator service account**

How a back end authenticates as its operator service account, the developer's identity for requests that bill customers, depends on the tool it uses. This applies to Linked billing, a beta Claude API feature.

| Tool | Credential | Environment variable |
| --- | --- | --- |
| cURL to the Claude API | The service account's access token | `ANTHROPIC_AUTH_TOKEN` |
| SDK and CLI | Federation settings, including the federation JWT's file | Several, including `ANTHROPIC_IDENTITY_TOKEN_FILE` for the file |

cURL therefore works from an access token, while SDK and CLI code is pointed at the federation JWT through `ANTHROPIC_IDENTITY_TOKEN_FILE`.